**Q: Does the `/fact-check` prompt say anything about what Claude should do when it isn't sure?**

It does, in its final line. After the verification process and the report template, the `/fact-check` command prompt of the research agent in Anthropic's claude-agent-sdk-demos repository ends with this instruction:

```
Be rigorous and objective. Acknowledge uncertainty where it exists.
```

Claude is thus told to be rigorous, to be objective, and to state uncertainty openly where there is any. The report format has places to express it: the UNVERIFIABLE verdict is for components that cannot be confirmed with available sources, and the header includes a Confidence field set to HIGH, MEDIUM or LOW.